**Q: On our Windows machines, endpoint security used to pop up a PowerShell prompt whenever someone launched Claude Code. Do we still need to plan around that?**

The startup behavior behind that prompt was changed in Claude Code 2.1.221, released August 4, 2026. Earlier versions spawned PowerShell on Windows to read process creation times, which tripped endpoint security tools that gate `powershell.exe`. From 2.1.221, those times are read through a native kernel32 call instead, so such tools no longer prompt for it. The improvement concerns Windows startup and that process-time lookup. If the prompt still appears at launch on a machine, run `claude --version` there to see whether it is on an older release.